**Q: If MCP is stateless, how do I handle something like a long job that the client starts in one call and comes back to in later calls?**

Give the job an explicit identifier and have the client pass it on every related request. The Model Context Protocol (MCP) specification 2026-07-28 requires this: state that needs to span multiple requests, such as long-running tasks or application-level handles, MUST be referenced by an explicit identifier that the client passes on each request.

The server finds the job from the identifier in the request it is processing. It should not infer which job is meant from earlier requests, even ones on the same connection or stream, and it SHOULD NOT require the client to reuse the same connection or process for the later calls.